A teacher who opens the Claude for K-12 collection on Claude Academy and looks under "Start here" will see a course at the top of the list that takes roughly 3 hours. That time covers 10 lessons along with 1 quiz. This first entry is "AI Fluency for pK–12 educators," which teaches practical AI fluency through the 4D Framework.